**Q: After `/fork`, Claude Code printed a single line. What does it tell me, and can I jump into the copy from there?**

That line is the confirmation for the background copy of your conversation. It shows three things: the copy's state, such as `session running`; the name of its row in agent view, the research-preview screen opened with `claude agents`; and its session ID, which you can pass to `claude attach`.

To switch into the copy, click the name. The session you're in moves to the background, the same as pressing `←`, and agent view opens the copy's session. You can also run `claude attach <id>` from a shell with the ID shown.